**I want a status badge per customer. What values can `enforcement_status` take on a user profile, and which wins if there's both a restriction and a ban?**

The ban wins. `enforcement_status` on a Claude Platform user profile condenses its open enforcement actions (restrictions or bans placed by Anthropic) into a single value:

- `unrestricted`: the profile shows no open action.
- `restricted`: one or more actions are open, and none of them is a ban.
- `banned`: a ban is open.

Because `restricted` requires that no ban be open, a profile with both kinds of action reads `banned`. Anthropic can add values to the enforcement fields, so give your badge a fallback for a value it doesn't recognize.